# Walkthrough: Inviting One Person to a Claude Artifact by Email

Email invitations give a specific person access to a Claude artifact. The feature is in beta on Pro, Max, Ultra, Team and Enterprise plans. Where "Anyone with the link" admits whoever has the link, each invitation can be accepted by only one person.

Check the artifact first. Invitations aren't possible for artifacts that connect to other websites, or for artifacts with an uploaded file that's still being checked or didn't pass the check. The "Share" menu tells you when either case applies.

Then send the invitation:

1. Open the artifact and click "Share."
2. Type the address in the field at the top of the menu. It's labeled "Invite people by email" on Pro, Max and Ultra plans, and "Add people" otherwise.
3. Select the Invite option that shows the address.
4. Under "Their access," choose "Viewer," "Commenter," or "Editor."
5. Click "Invite."

On Team and Enterprise plans, an address that belongs to someone in your own organization adds that person directly, and no invitation goes out.

Accepting requires a Claude account. The recipient's existing account works even if it uses a different email address, and Claude won't tell you whether they have one.

An invitation isn't locked to the address you typed. Anyone with the link in the email can accept it with their own Claude account, including a person it was forwarded to. The exception is an organization that only allows invitations within its parent organization, where only people in that parent organization can accept.